**`forbidden` response from a Claude Code webhook channel**

`forbidden` is what `curl` prints when a Claude Code webhook channel server (research preview; an MCP server that relays HTTP POSTs to Claude) contains this TypeScript check in its Bun `fetch` handler and the request fails it:

```ts
const local = /^(localhost|127\.0\.0\.1)(:\d+)?$/i.test(req.headers.get('host') ?? '')
if (!local || req.headers.has('origin')) return new Response('forbidden', { status: 403 })
```

Such a server accepts only a `Host` of `localhost` or `127.0.0.1`, and only requests with no `Origin` header. Send the request to `localhost` on the configured port and leave `Origin` out.